**Pend requests in the Decision & Notification subskill**

The Decision & Notification subskill of the Prior Authorization Review skill, published in Anthropic's anthropics/healthcare GitHub repository, handles three decisions: APPROVE, DENY and PEND. A pend holds the request while more documentation is sought. For that case the subskill tells Claude to make the request actionable, with the hint "Specify exact documents, dates, details needed". Its quality checklist likewise requires that documentation requests be specific whenever a request is pended.